**Q: Yesterday I set "Safety Case and Transcript storage" to "Not copied to your storage" on our EFS workspace. Next up is deleting the storage destination and the IAM roles, correct?**

Only if the bucket has also stopped receiving Sealed Safety Data. In Enterprise Frontier Safeguards (EFS, in beta), the option you chose on the Claude Console's **Data retention** page stops just two things from being copied to your Amazon S3 bucket: Transcripts and Safety Cases. It's the right setting for that narrower goal.

When Sealed Safety Data still goes to the same bucket, you're finished after that change. Skip the remaining steps for retiring a bucket: leave the storage destination listed, and leave the bucket's IAM roles where they are.